**Incident review: the blank key that broke a demo**

*What happened.* An hour before a demo, Noor's `ant` commands began failing authentication. `ant` is the command-line tool for the Claude API. Noor had signed in with `ant auth login`, which stores OAuth tokens in a profile on disk, and expected that profile to be used.

*First cause.* Her shell startup file still exported an `ANTHROPIC_API_KEY` from an old project. An exported `ANTHROPIC_API_KEY` or `ANTHROPIC_AUTH_TOKEN` outranks every login profile, which makes it the top authentication trap in `ant`. The single exception, from version 2.17.0, is a profile passed with `--profile`, and Noor wasn't using that flag. `ant` printed a note about the override on stderr, but her demo script discarded stderr.

*Second cause.* Her attempted fix changed the line to this:

```sh
export ANTHROPIC_API_KEY=""
```

A blank value still holds the variable's place in the precedence order. `ant` did not move on to the profile; it authenticated with an empty key. Only an unset variable gives up the slot.

*How it was found.* A colleague ran `ant auth status`, which names the credential source that won and the active workspace. It pointed at the environment variable.

*Immediate fix.* They removed both variables for a single command and confirmed that the profile worked:

```sh
env -u ANTHROPIC_API_KEY -u ANTHROPIC_AUTH_TOKEN ant models list
```

*Follow-up actions.*
1. Delete the export line from the startup file instead of blanking it.
2. Let the demo script show stderr.
3. Read `ant auth status` by eye before a demo. Its exit code is not a health check, so the script doesn't test it.